**Q: Our finance lead needs to join a Workspace, so I was going to add her through the Claude API with the billing role. I can pass any role there, can't I?**

Not that one. On the Claude API's Create Workspace Member endpoint (`POST /v1/organizations/workspaces/{workspace_id}/members`), the `workspace_role` body parameter cannot be `workspace_billing`. Its type is `NoBillingWorkspaceRole`, and it accepts four values:

- `"workspace_admin"`
- `"workspace_developer"`
- `"workspace_restricted_developer"`
- `"workspace_user"`

The response type is broader than the request type. The `WorkspaceMember` object that the endpoint returns uses `WorkspaceRole`, which does list `"workspace_billing"`. When you create a member through this endpoint, though, you must pick from the four values above.